# From declaration to dispatch: where the names in computer use come from

A Claude Messages API request can declare tools in two shapes, and a computer use request often holds both:

```json
[
  {"type": "computer_toolset_20260801"},
  {"type": "text_editor_20250728", "name": "str_replace_based_edit_tool"},
  {"type": "bash_20250124", "name": "bash"}
]
```

The first entry has no `name`. It is a toolset, meaning one declaration that gives Claude 17 member tools such as `screenshot`, `left_click`, `type` and `zoom`. The text editor and bash entries each pair a `type` with a `name`. Claude typically uses those two alongside computer use, but they are optional. The request must also carry a user prompt that requires desktop interaction, and it needs no beta header. Claude Opus 4.7, Claude Opus 4.6, Claude Sonnet 4.6 and Claude Opus 4.5 are different: they support computer use only through `computer_20251124`, which does require a beta header.

Member names appear in the response. Partway through saving a cat picture, `claude-opus-5-6` might return this `content`, in which a sentence of text precedes two calls:

```json
[
  {"type": "text", "text": "I'll open the web browser to find a picture of a cat."},
  {"type": "tool_use", "id": "toolu_01WkoTUvSHDzTBu2xnGk8Ep8", "name": "left_click",
   "toolset_name": "computer", "input": {"coordinate": [512, 742]}},
  {"type": "tool_use", "id": "toolu_017nJn3RgSCkTMwuZDb4uUov", "name": "screenshot",
   "toolset_name": "computer", "input": {}}
]
```

Each call identifies itself with two fields. `name` gives the member, and `toolset_name` gives the toolset, written as `"computer"` rather than the versioned `type` string. The application picks a handler from that pair, here `computer` with `left_click` and then `computer` with `screenshot`. It performs each action with the block's `input` on its own container or virtual machine.